`.last_review_session` is the session file that decides how `scheduled_review.py`, the Claude Cookbook's scheduled repository reviewer script for the Python Claude Agent SDK, begins a run. When the file is absent from the script's service directory, the review is cold, meaning it starts without resuming any earlier session. When the file is present, the script resumes the previous session. The script's `read_state` function holds this persistence, which ordinary variables stood in for in the notebook version of the reviewer.